**A table before Step 2**

Before any schema is executed against clinical notes, the user gets to see it laid out as a table and confirm it. This checkpoint sits between defining the variables to extract and running the extraction. It comes from Step 1 of clinical-note-extract, an Anthropic skill in the anthropics/healthcare GitHub repository, which directs Claude: "Echo the schema back as a table and confirm before proceeding to Step 2."